The Code Review Plugin's README, in Anthropic's claude-plugins-official repository, lists five best practices for the `/code-review` command. It recommends maintaining clear CLAUDE.md guideline files for better compliance checking, trusting the 80+ confidence threshold because false positives are filtered, and running the command on all non-trivial pull requests. It also advises treating the agents' findings as a starting point for human review and updating CLAUDE.md when review patterns recur.